**Q: I was told GitHub is the only place Anthropic offers its interactive prompt engineering tutorial. True?**

No, there is a second format. Anthropic has a lighter-weight version of the prompt engineering tutorial built as an interactive Google Sheets spreadsheet:

https://docs.google.com/spreadsheets/d/19jzLgRruG9kjUQNKtCg1ZjdD6l6weA6qRXG5zLIAhC8

The GitHub one, `anthropics/prompt-eng-interactive-tutorial`, is the example-filled tutorial on fundamentals. It was written for Claude 3 models, and Anthropic says to follow the "Prompting best practices" page where that page and the GitHub tutorial differ. Either tutorial is a starting point for people who learn to prompt Claude interactively, with the spreadsheet being the lighter of the two.